The gateway in the Kubernetes tier of the Claude Agent SDK hosting cookbook is a FastAPI service that sits between callers and the agent pods. It talks to the Kubernetes API to manage pod lifecycles, creating agent pods on demand and deleting them. Incoming traffic on `/sessions/{id}/messages` is routed by the gateway to the right pod for that session, and the gateway cleans pods up once their sessions go idle.